**Don't I have to create an agent, an environment and a session before I can use Agent Skills with Claude?**

Not on the Messages API. `client.beta.agents`, `sessions` and `environments` belong to Managed Agents, a separate surface, and Messages API skills use none of them.

Agent Skills, which are packages of task-specific instructions and files, are enabled on an ordinary `client.messages.create(...)` call with no beta header. You set the `container` parameter and add the code execution tool beside it. In Python:

```python
response = client.messages.create(
    model="claude-opus-5-6", max_tokens=16000,
    container={"skills": [{"type": "anthropic", "skill_id": "docx", "version": "latest"}]},
    tools=[{"type": "code_execution_20260521", "name": "code_execution"}],
    messages=[{"role": "user", "content": "Write a one-page project brief"}],
)
```